A hardware startup let Claude read the manuals on its wiki by allowing the pattern `/docs`. During review, an engineer notices that `/private/docs/plan` fits the same rule.

This is how path patterns behave in the Claude Tag API, a beta for Claude Enterprise organizations. A domain entry, the allow or block rule stored in a Bundle, lists RE2 regular expressions in `match.path_patterns`, and an expression may match at any position in the path. The pattern `/docs` therefore accepts `/docs`, `/docs-old` and `/private/docs/plan`.

Putting `^` first ties the match to the beginning of the path. The pattern `^/docs/` selects paths under `/docs/` and excludes both unwanted ones. It also excludes `/docs` itself, because that path lacks the trailing slash.

```json
{"match": {"path_patterns": ["^/docs/"]}}
```

Sent as an update to the entry, this list replaces the stored one.